**Keeping people from joining a permissive group**

Giving some members more relaxed Claude Code server-managed settings raises a risk: someone might add themselves to that group in the admin console to receive the relaxed policy. An Enterprise organization avoids this through its choice of group when adding the group configuration, a feature not yet offered where HIPAA is enabled. For any configuration that loosens policy, select a group that the identity provider syncs through SCIM.